**I'm a PHP dev and my friend writes C#. Do we both have to hand-roll HTTP calls to Claude, or do SDKs exist for our languages?**

SDKs were released for both of you. Anthropic launched the PHP SDK in beta on August 27, 2025, and its GitHub repository is `anthropics/anthropic-sdk-php`. The C# SDK followed in beta on September 8, 2025, at `anthropics/anthropic-sdk-csharp`. Each was labeled beta at launch. The full addresses are `https://github.com/anthropics/anthropic-sdk-php` for you and `https://github.com/anthropics/anthropic-sdk-csharp` for your friend.